"Where have big companies actually tried this first?" a management consultant asks while preparing a workshop for a client who wants a shortlist of departments for a first AI trial. Anthropic's Enterprise AI Transformation Guide gives her a starting list. It names five functional areas that it calls key and popular: engineering, legal, marketing, finance and customer support. According to the guide, teams at Rakuten, Intuit, Thomson Reuters and Amazon have chosen these areas for their pilot projects when mapping high-impact use cases. The guide does not assign a particular area to a particular company. It suggests considering these areas and then choosing among them according to the organization's own current pain points and potential for sustained improvement, so she can present the five as candidates for her client to weigh against its own problems.